Ten minutes before the team's Monday standup, a social media coordinator has a spreadsheet full of numbers and needs something colleagues can absorb at a glance.

The weekly marketing report template fits this meeting. It belongs to the performance-report skill (`/performance-report`) in Anthropic's marketing plugin, which describes it as a quick-scan format for team standups. The template has four parts:

1. The top 3 metrics, each with its week-over-week change.
2. What worked this week, in 1-2 bullet points with data.
3. What needs attention, also in 1-2 bullet points with data.
4. This week's priorities, as 3-5 action items.

Following it, the coordinator picks three numbers out of the spreadsheet, attaches a figure to each success and each concern, and ends with no more than five actions.